Gabriel has installed a dozen Claude Code plugins with no questions asked. Today an install pauses, shows a shell command, and waits for an answer, and he wonders whether something has gone wrong.

Nothing has failed. Most plugins install through `claude plugin install` without a prompt, but two kinds are different: a plugin whose marketplace entry runs a command to install it, and one whose entry sets a `headersHelper` for its download. For these, Claude Code first prints the command and then asks:

```text
Run this command now? [y/N]
```

Gabriel can read the printed command before deciding. If he declines, nothing new is installed and the exit code is `1`. The output is `Aborted.` for a command-source prompt and `Aborted — the command was not run.` for a `headersHelper` prompt.